**Which Claude Enterprise audit log event answers which question**

Owners and Primary Owners of a Claude Enterprise organization can export 180 days of audit logs; other plans don't have them. The quickest way through an export is to pick the right value in the `event` column, then read the matching field in `event_info`, the column of event-specific details.

| Question | Event | Field in `event_info` |
|---|---|---|
| Was JIT (just-in-time) provisioning switched on or off? | `org_jit_toggled` | `jit_provisioning_enabled` |
| Which Microsoft Entra tenant was disconnected? | `org_entra_tenant_unlinked` | `entra_tenant_id` |
| Which domain was verified for domain capture? | `org_domain_verified` | `domain` |
| Did Anthropic start an organization data export? | `org_data_export_started` or `org_data_export_completed` | `initiated_by_anthropic` |
| Was a conversation given a new name? | `conversation_renamed` | `new_name` |

A few details affect the choice. Either data export event answers the question about Anthropic, because both carry the yes/no field `initiated_by_anthropic` together with `export_type`, which covers all organization data. The JIT and domain verification events, both added on 2024-09-04, have no entity type, so their specifics sit in the event info. For a disconnected tenant, the tenant's ID is the only field listed.

Conversations call for the most care. `conversation_created` and `conversation_deleted` list no event info fields at all, and although `conversation_renamed` lists `new_name`, chat titles and content aren't available in audit log exports. A question about what a chat contained belongs to data exports, through which Primary Owners can export chat inputs and outputs.